**`tasks/list` must cover what `tasks/get` can reach**

`tasks/list` returns a list of tasks and `tasks/get` returns the current state of one task in SEP-1686 (Tasks), a Model Context Protocol proposal created 2025-10-20. The proposal ties the two methods together: if a requestor (the party sending the requests) can retrieve a task through `tasks/get`, that task MUST also be retrievable through `tasks/list` for the same requestor. SEP-1686 is the historical record of the experimental tasks feature in the `2025-11-25` specification; the draft specification moves tasks into the `io.modelcontextprotocol/tasks` extension.